One half of a two-person team building a wine-cellar inventory app writes Python, and the other writes Go. The Go developer needs a Claude Managed Agents call she hasn't used before, so she borrows her partner's method name, capitalises it, and hopes it compiles.

Translating by eye is the wrong method here. A Managed Agents class, method, namespace, field or behavior in Go should be looked up in the Anthropic Go SDK repository or on the relevant documentation page. It should not be guessed, extrapolated from another language's SDK, or inferred from cURL request shapes.

The Go bindings have names of their own. Passing a plain agent ID to a session, for instance, looks like this:

```go
Agent: anthropic.BetaSessionNewParamsAgentUnion{OfString: anthropic.String(agent.ID)},
```

Names can also differ by release: the version-selecting field `OfBetaManagedAgentsAgent` is `OfBetaManagedAgentsAgents` in Go SDK 2.16.0 and earlier. She should confirm the exact binding before writing the call.